# Side by side: reading status line input in `sh` and PowerShell for Claude Desktop on 3P

Claude Desktop on third-party (3P) sends its status line program one line of JSON on standard input and shows the program's first non-empty output line above the message box:

```json
{"session_id":"local_1f0c2a9e-7b3d-4c58-9a16-5e2d8b40c7f3","model":{"id":"claude-sonnet-5","display_name":"Claude Sonnet 5"},"cost":{"total_cost_usd":1.24}}
```

**macOS and Linux.** A shell script can pull out the session's estimated cost with `sed`. The pattern accepts digits and a dot, which fits the value's format: a US dollar number with up to six decimal places and no exponent.

```sh
#!/bin/sh
LC_ALL=C
export LC_ALL
cost=$(sed -n 's/.*"total_cost_usd":\([0-9.]*\).*/\1/p')
[ -n "$cost" ] || exit 0
printf 'Session cost (estimate): $%.2f\n' "$cost"
```

For the input above it prints `Session cost (estimate): $1.24`. When `cost` is absent, the `exit 0` line ends the script with no output, and no status line shows.

**Windows.** A `.ps1` script reads the line with `[Console]::In.ReadLine()` and parses it with `ConvertFrom-Json`, after which fields are properties. Colors are ANSI codes assembled from `[char]27`: `[33m` for yellow and `[0m` to return to gray.

```powershell
[Console]::OutputEncoding = New-Object Text.UTF8Encoding $false
$line = [Console]::In.ReadLine()
$session = $line | ConvertFrom-Json
$esc = [char]27
Write-Output ($esc + '[33m' + $session.model.display_name + $esc + '[0m')
```

For the same input this shows "Claude Sonnet 5" in yellow.

On either platform, fields with no value are left out, so a script has to handle a missing `model` or `cost`. The `cost` field is absent when `inferenceModelPricingEnabled` is off, when the session has no priced estimate yet, or when the usage ledger (Claude Desktop's local record of estimates) couldn't be read. Showing $0 is the wrong response to an absent `cost`.